**Comparison: in-process worker or one sandbox per session**

Tool execution on a Claude Managed Agents (beta) `self_hosted` environment can be arranged in two ways. An in-process `EnvironmentWorker` (Python, TypeScript or Go) claims work and runs the tools itself. In the sandbox-per-session pattern, one component claims the work item and a separate sandbox services it.

Both patterns involve the same two access credentials. `ANTHROPIC_ENVIRONMENT_KEY` is one you generate in the Console, scoped to an environment's work queue. The work item's `secret`, known as `ANTHROPIC_WORK_SECRET`, comes from Anthropic with every claimed item and is scoped to one session. Holding it allows posting events for that session and reading or writing the memory stores attached to it.

| Question | In-process worker | Sandbox per session |
|---|---|---|
| How does the work secret arrive? | The worker picks it up from the claimed item. | You forward it into the sandbox. |
| What do you write? | Nothing. | Set `ANTHROPIC_WORK_SECRET` there, or pass `work_secret=` / `workSecret` / `WorkSecret`. |

Inside the sandbox, `.handle_item()` (`.handleItem()`, `.HandleItem()`) services the already-claimed item and falls back to `ANTHROPIC_WORK_SECRET` for the secret. Because you carry the value in this pattern, you also control where it lands. Deliver it to the sandbox serving that session and nowhere else; images, shared volumes and logs must never contain it.

A separate rule applies under either pattern when the agent runs untrusted code: use one workspace and one environment per trust boundary. Two parties that should not trust each other's code therefore get two workspaces and two environments, each environment with its own key.